**We back up Postgres, so I figure our self-hosted Claude Managed Agents server is fully recoverable. And I should hang on to `secrets.env` for the passwords, right?**

Both assumptions need adjusting. On Kubernetes, the self-hosted Claude Managed Agents server (access through your Anthropic account team) encrypts the credentials it stores with `CMA_STORE__CREDENTIALS_ENCRYPTION_KEY`, kept in the Secret `cma-server-keys`. A restored database needs that key, so save a copy outside the cluster. During the install the key sits in the shell variable `ENCRYPTION_KEY`, which you can print:

```bash
echo "$ENCRYPTION_KEY"
```

The `secrets.env` file is temporary. It holds the database password and your Claude API key, with mode 600, and does not contain the encryption key. Delete it once the Secrets exist. The `cma-server-db` Secret keeps the database password.